**A request with no customer to charge**

Take a Claude API call that carries no customer's access token and doesn't set `bill_to: "user_profile"` in `billing_policy`. Such a call bills no customer. If Anthropic has limited your organization to billing customers in Claude Platform OAuth linked billing (beta), your organization can't cover the cost, and sending the call again as one billed to yourself doesn't work. Change it so that a customer pays, through either of those two routes. A call without a customer to bill is the first cause to rule out for `403 linked_billing_required`.